An error such as `Auto mode needs a newer version of Claude Code` can appear in Claude Desktop on an LLM gateway when an Auto mode turn fails on an older app version after Claude Code's built-in safety check has ended on February 16, 2027. Order matters for organizations that manage their own Claude Code installs on SSH hosts: those hosts get updated before the devices. Every device then needs Claude Desktop 19.9903.1 or later.